Overwriting a token file in place could let a sandboxed agent read it halfway through the write. For a Linked billing customer's OAuth access token, in the Claude Platform OAuth beta, the update goes to a separate new file with mode `0600` first, which is then renamed over the existing one. The Python function below runs in the sandbox as the agent's user, using `tempfile.mkstemp` for the new file and `os.replace` for the rename.

```python
import json
import os
import tempfile
from pathlib import Path


def write_credentials_file(
    config_dir: Path, profile: str, token: str, expires_at: int
) -> None:
    credentials_dir = config_dir / "credentials"
    credentials_dir.mkdir(mode=0o700, parents=True, exist_ok=True)
    body = {"type": "oauth_token", "access_token": token, "expires_at": expires_at}
    handle, temporary_path = tempfile.mkstemp(dir=credentials_dir)
    with os.fdopen(handle, "w") as temporary_file:
        json.dump(body, temporary_file)
    os.replace(temporary_path, credentials_dir / f"{profile}.json")
```